# How much a plugin has to contain

Mei, a technical writer, wants to share one set of editing instructions with colleagues who use Claude Code. The example plugin she looked at had many folders, and she began creating empty copies of each one, assuming they were mandatory.

She can stop. A Claude Code plugin is built from components, such as skills, commands, agents, hooks, MCP servers and LSP servers, and no component type is required. The author adds only the ones the plugin needs.

Mei's instructions belong in a skill, which is a `SKILL.md` file in its own directory under `skills/`. Her plugin needs no `agents/` folder, no `hooks/hooks.json`, no `.mcp.json` and no `.lsp.json`. If she adds another component later, she runs `/reload-plugins` in a running session or starts a new session so that Claude Code loads it.